**Our product manager only wants to watch token consumption, spend, and rate limits on Claude Platform on AWS. Does she need Admin?**

She doesn't. The Claude Console's **Developer** role gives read access to usage, cost, and rate limit information, which covers what she wants to watch. **Admin** is the broader of the two roles: it grants all Console pages and settings available for Claude Platform on AWS. The line falls between viewing limits and changing them. Requesting higher rate limits takes the Admin role, and so does setting monthly spend limits for the organization and its workspaces. If she later wants a limit raised or a monthly limit set, someone signed in as Admin has to do it.